# Design note: a gateway in front of MCP servers

**Context.** The gateway is an intermediary for traffic using the Model Context Protocol (MCP) Streamable HTTP transport, revision 2026-07-28. It routes and rate-limits by tenant using mirrored headers, meaning HTTP headers that copy values out of the JSON-RPC body.

**What makes the headers trustworthy.** In this revision, a server that processes the body MUST refuse any request where header and body values disagree. The rule exists because components that consult different sources of truth can be played against each other, for example a load balancer choosing a route from the header while the server acts on the body.

**Version check.** That protection depends on the protocol version in use. An intermediary that enforces policy from mirrored headers SHOULD confirm that `MCP-Protocol-Version` names a version requiring header–body validation. When the header is absent or names an older version, the intermediary SHOULD reject the request instead of relying on values that have not been validated. The gateway runs this check before any routing or rate-limit decision.

**Error format.** For a validation failure, an intermediary MUST respond with a suitable HTTP error status, and `400 Bad Request` is one example. A JSON-RPC error body is optional for intermediaries, so the gateway may send the status alone.

**Retries look like originals.** Multi Round-Trip Requests (MRTR) deliver sampling, elicitation and roots interactions as input requests inside results. When the client retries, `Mcp-Method` and `Mcp-Name` are identical to those on the first request. The sole markers of a retry are `inputResponses` or `requestState`, both in the body, so a rule that reads only those two headers cannot separate a retry from the request it follows.